**Taking a plugin out of one project**

Lena's mobile team has stopped using a code formatting plugin that she once installed for the whole repository. She was about to edit settings files by hand to get rid of it.

Claude Code's `claude plugin uninstall <plugin> [options]` does the job from the shell, and `remove` and `rm` are aliases for `uninstall`. It removes an installed plugin from a single scope. The scope names the settings file that the command writes to, and it is chosen with `-s` or `--scope` as `user`, `project` or `local`. The default is `user`, so Lena has to ask for `project`:

```bash
claude plugin uninstall formatter@my-marketplace --scope project
```

The success message is `Successfully uninstalled plugin: formatter (scope: project)`. In a terminal the line drops the word `Successfully`; it stays when stdout or stderr isn't a terminal.